**Session resources and Files API uploads in Managed Agents**

Session resources let Managed Agents mount files uploaded with the Files API in a session's sandbox. Mounted files appear under `/mnt/session/uploads` and are read-only. As an alternative to mounting, a `user.message` event can refer to an upload by `file_id` in an `image` or `document` block. For results, files that the agent writes to `/mnt/session/outputs/` can be downloaded with the Files API.